The "Don't" list in the Zoom plugin's contributing guide, located at `partner-built/zoom-plugin/CONTRIBUTING.md` in anthropics/knowledge-work-plugins, has five items. Contributors should not include unverified information, speculate about undocumented behavior, copy proprietary code without permission, include outdated or deprecated APIs without noting it, or over-engineer examples. The list sits under the guide's Quality Standards heading, after the "Do" list.